**What survives when an airline's crew-rostering bot gains a slow solver?**

A regional airline's rostering bot keeps each chat on a server-held thread, switches to a backup model when needed, swaps tools in and out mid-chat, and may later route traffic through a security check. The team is adding a roster solver as an async tool on the Claude Messages API.

Mid-conversation tool changes, adding or withdrawing a tool, are supported. Server-side fallback is supported with limits. Message threads are also supported with limits: a thread is short-lived, so a solver that runs for minutes can outlive it, and a continue request that sends a result can return a 404 error with the code `thread_not_found`. Recovery means replaying the conversation in a new create request that includes the result. Inference hooks, the feature involving an AI security server, are available only to Claude Enterprise organizations.